Rosa runs a small landscaping business and keeps her customers, text threads and site visits in GoHighLevel, her customer relationship management (CRM) system. She would like to ask Claude about a client's conversation history or upcoming appointment without switching back and forth between tools.

MakeBox for GoHighLevel, a plugin listed in the Claude marketplace, addresses this. It connects the GoHighLevel CRM to Claude through MakeBox MCP, so that a user can work with contacts, conversations, SMS, appointments, pipelines and supported workflows. Those areas cover the records Rosa cares about. The word "supported" matters for workflows: the listing promises supported workflows, not every workflow. To get it, Rosa opens the plugin's marketplace page, https://claude.com/marketplace/plugins/makebox-for-gohighlevel, and uses the "Add to Claude" link.